`budget` on a Managed Agents (beta) deployment appears in the example response of the Claude API's List Deployments endpoint with `type: "limit"` and a `max_list_cost` object. That object holds an `amount` and a `currency`. The amount is a string expressed in cents, so the example value "2500" in `USD` means $25, not $2,500.

```json
"budget": {
  "max_list_cost": {"amount": "2500", "currency": "USD"},
  "type": "limit"
}
```